`client.Beta.Organization.ServiceAccounts.Archive` archives an organization service account. This beta method of the Anthropic Go SDK sends POST /v1/organizations/service_accounts/{service_account_id}/archive and returns the `*anthropic.BetaServiceAccount` together with an `error`. It takes a context, the service account ID as a string and a body of type `anthropic.BetaOrganizationServiceAccountArchiveParams`. The `ServiceAccounts` service offers `Archive` but has no `Delete` method.

```go
client.Beta.Organization.ServiceAccounts.Archive(ctx context.Context, serviceAccountID string, body anthropic.BetaOrganizationServiceAccountArchiveParams) (*anthropic.BetaServiceAccount, error)
```